**I'd like Claude to help me configure our self-hosted Claude Managed Agents server, but I want its advice to match the release we installed. Is there something I can give it?**

There is: `operator-guide.md`. The archive of every self-hosted Claude Managed Agents release contains this operator guide, written for that particular version. Have Claude read the file, so that it can help with configuring your server, running it, and writing code that connects to it.

In a self-hosted deployment, you install each release yourself. When you upgrade, give Claude the `operator-guide.md` from the new release's archive, since each copy covers the version it ships with.